An IT helpdesk bot on the Claude API has 50 tools, covering password resets, printer queues, software licenses and more. Its developer wrote a keyword matcher that guesses which tool descriptions to send for each ticket, and the guesses are often wrong.

Tool search on Claude Platform lets Claude discover tools itself. Tool definitions, the schemas that describe each tool, stay out of the context window until Claude asks for them. The setup has two steps:

1. Mark the tools with `defer_loading: true`.
2. Add a tool search tool to the request.

With that in place, the 50 schemas are no longer loaded into context upfront. When a ticket is about a stuck printer, Claude can look up the tool it needs on demand. The lookup costs one extra turn, and baseline context usage drops substantially in exchange.